**scANVI label transfer: genes in my query don't line up with the reference atlas. Why, and what's the fix?**

Different gene naming is the cause given for a gene mismatch by the label transfer reference in the scvi-tools skill of Anthropic's bio-research plugin, and its solution is to convert gene IDs. The reference here is the annotated dataset, and the query is the unannotated one that receives the labels. That document marks using the same genes as the reference as critical when preparing query data, and it counts the shared genes like this:

```python
common_genes = adata_ref.var_names.intersection(adata_query.var_names)
print(f"Common genes: {len(common_genes)}")
```

Convert the IDs so that the two datasets name their genes the same way.